MCP request payloads sent by Claude, OAuth tokens among them, could be exposed if someone managed to pose as the customer's gateway. In MCP Tunnels (private beta), two stolen items are enough for that impersonation: the tunnel token plus one of the customer's TLS private keys, and either key will do. File permissions, encryption at rest, and secrets management should all be applied to these credentials in line with the organization's own security requirements.